# On-call runbook: session creation or agent save is rejected for a Managed Agents team

Use this when a Claude Managed Agents (beta) coordinator, an agent that delegates to a roster of other agents, starts failing validation.

**Step 1: note which call failed.** A 400 validation error about inference geography can come from saving the agent or from `sessions.create()`.

**Step 2: if the save failed, list the pins.** An agent pins its inference geography with `model.inference_geo`. Write down that value for the coordinator and for each roster member. Only two states are valid: all of them hold the same value, or none of them is set. A pinned coordinator with one unpinned member is a mismatch, and so is an unpinned coordinator with one pinned member. Align the values and save again.

**Step 3: if the save succeeded but the session failed, inspect the `model` override.** The same check runs when a session-create `model` override changes any of the pins. Overrides apply to the coordinator and its `self` copies, while roster agents referenced by ID keep their own configuration. An override that alters the coordinator's pin can therefore break a roster that was uniform when saved. Adjust the override so that the pins still all match or all stay unset.

**Step 4: if the complaint is about the `multiagent` type, check the platform.** Amazon Bedrock takes only `{"type": "coordinator", "agents": [...]}`, and advisor models are not available there. On other platforms, `multiagent_20261001` needs the `managed-agents-2026-04-01` beta header, which the SDK sets automatically on `client.beta.agents.*` and `client.beta.sessions.*` calls. If the API rejects the type, surface the error to the person who owns the agent and leave the beta headers as they are.